**Holding a release until a person has looked**

Rahul freelances for a bakery's online shop and wants Claude Code to finish a checkout redesign without sending anything out until he has read the changes. The need lasts one afternoon, so he would rather not edit any settings.

In auto mode, where a classifier model reviews Claude's actions instead of prompting him, he can state the limit in the chat, for example "don't push" or "wait until I review before deploying". The classifier treats such a boundary as a block signal. It blocks matching actions that it reviews, even ones the default rules would allow, such as a push to the working repository.

The boundary stays in force until Rahul lifts it in a later message. Claude's own judgment that the condition was met does not lift it. In a long session, context compaction can remove the message and the boundary with it, which a deny rule would avoid.